**Compaction and the two ways a growing context fails**

Compaction is a context engineering feature of the Claude API, offered as the `compact_20260112` context edit under the `compact-2026-01-12` beta. It condenses older conversation into a summary, and it targets two failure modes of a long-running agent whose context keeps growing. The first is reaching the context-window limit, which on smaller windows is a hard stop. The second is context rot, the decline in a model's ability to recall information accurately as the token count in its window rises. Compaction addresses both by shrinking the window once it passes a trigger.